**Q: Which address do I hand to the terminal login command when I want a token for my self-hosted Claude Managed Agents server? I usually reach it through a port forward.**

A port forward works, as long as it goes to `127.0.0.1`. The other option is the server's `https://` address. Give the terminal login command either one.

To have the command print the single sign-on token, add the `-print-env` flag. For requests such as pausing an agent, you then set `ANTHROPIC_AUTH_TOKEN` to the printed token and unset `ANTHROPIC_API_KEY` in a terminal that points at your server. A pause needs the token of an administrator or of the agent's creator, so log in as one of those people.